The `try` block in the Claude Managed Agents (beta) loop for following dynamic workflow runs wraps one call: the `events.send` that posts a `user.custom_tool_result`. The developer's own tool function, `call_tool`, runs above it and is not covered. Only `anthropic.BadRequestError` is caught in Python; the TypeScript SDK's name for it is `Anthropic.BadRequestError`.

```python
result = call_tool(event.name, event.input)  # outside the try
try:
    client.beta.sessions.events.send(
        session.id,
        events=[{
            "type": "user.custom_tool_result",
            "custom_tool_use_id": event.id,
            "content": [{"type": "text", "text": result}],
        }],
    )
except anthropic.BadRequestError as error:
    print(f"Answer to {event.name} refused: {error.message}")
```